Discarding `/memories/old_file.txt` and discarding a folder full of subfolders use the same request shape; only the path changes. For a folder, everything inside goes with it, at every depth. A path of exactly `/memories` should be refused by your application, which matches the tool description telling Claude that it cannot remove the memory root. All of this describes `delete`, one of the commands your code implements for the Claude API memory tool.

```json
{"command": "delete", "path": "/memories/old_file.txt"}
```